A QA team has Claude click through a storefront's checkout pages to test them. To shrink requests, a developer strips every page capture from the history on some turns and includes captures on others. Caching of the conversation becomes erratic.

With the browser use tool on the Claude API, screenshot presence affects the messages cache, exactly as it does with the computer use tool. The messages cache is the last level of the prompt cache, whose prefix runs `tools`, then `system`, then `messages`. Going from images present to images absent, or back, invalidates that last level and leaves the two earlier ones valid.

Removing the logic that flips between the two states takes away this cause of misses. The team should still plan for a messages cache invalidation where a text-only conversation gains its first screenshot.